Starting outreach on an XO Medtech campaign, or deciding who to contact next, involves choosing a segment of the campaign's companies and contacts and preparing the first emails to them. In the XO Medtech plugin for Claude, both steps belong to the `plan-outreach-sequence` skill, and the emails that it produces are drafts for review.